A developer has a model generate moderation rules as JSON and reads every output by eye before trusting it. He wants code to check the document and feed into a fix-up step.

The Claude Cookbook guide "Content policy enforcement with Claude" ships such a checker. `validate_document` is the static checker that the policy compiler's repair loop uses: Claude turns each policy clause into rules over the schema's fields, and the validator checks the result. The function lives in `engine.py`, the model-free Python module that also evaluates rules, and not in `pipeline.py`, which holds the two Claude stages. The notebook imports it this way:

```python
from engine import evaluate, validate_document
from pipeline import compile_policies, compile_single_rule, extract_fields
```

Both files sit next to the notebook and are available in full on GitHub. The notebook needs Python 3.10+ and an `ANTHROPIC_API_KEY` in the environment or a `.env` file.